A regional sales manager has built a small app idea and has nowhere to run it without filing a ticket and waiting months. World Wide Technology (WWT) addressed this when it extended Claude beyond engineering, according to Anthropic's case study. After its engineers started with Claude in February 2026, WWT took it to the rest of the company in April at a workforce AI summit. That summit gave every employee Claude Cowork, Claude Code and Claude's premium models. Employees also received an environment where they can publish and host the applications they build. A business team with an idea no longer had to wait in IT's queue to see it working.